`pip install -e ".[dev]"` is the command that installs the development dependencies of the Claude Agent SDK for Python. The README of the `e2e-tests/` directory in the anthropics/claude-agent-sdk-python repository lists these dependencies as a requirement for running the end-to-end tests, the tests that call the actual Claude API.

```bash
pip install -e ".[dev]"
```